# Review comments on a PAR handler that generates its values once

A pull request adds a pushed authorization request (PAR) to a Python app that uses Sign in with Claude, a Beta Service whose endpoints and parameters can change. With PAR, the back end posts the sign-in values to `auth.claude.com` and gets a `request_uri` for the browser to carry. In the code, `AUTH` is `"https://auth.claude.com"`, and `par_body` is the author's helper that builds the JSON body.

```python
# Submitted version (has defects)
STATE = secrets.token_urlsafe(32)
NONCE = secrets.token_urlsafe(32)
VERIFIER = secrets.token_urlsafe(64)

def start():
    response = httpx.post(f"{AUTH}/v1/oauth/par", json=par_body(STATE, NONCE, VERIFIER))
    return response.json()["request_uri"]
```

**Comment 1.** Module-level constants are shared by every sign-in. Generate them inside the function so that each click gets new ones. The code challenge comes from authlib:

```python
from authlib.oauth2.rfc7636 import create_s256_code_challenge

state = secrets.token_urlsafe(32)
nonce = secrets.token_urlsafe(32)
code_verifier = secrets.token_urlsafe(64)
code_challenge = create_s256_code_challenge(code_verifier)
```

**Comment 2.** The status is never checked. When the PAR call fails, the browser must not be redirected. Call `response.raise_for_status()` before reading `response.json()["request_uri"]`.

**Comment 3.** Returning only the `request_uri` is not enough. Return `state`, `nonce`, `code_verifier` and `request_uri` together, and save them in the user's session on every click. Checking the callback, exchanging the code and validating the ID token (Steps 2 to 4) rely on the stored `state`, `nonce` and verifier.

**Comment 4.** The redirect is missing. With `par` as the saved dictionary and `CLIENT_ID` as the app's client ID, answer the click with a 302 to this URL:

```python
query = urlencode({"client_id": CLIENT_ID, "request_uri": par["request_uri"]})
redirect_to = f"{AUTH}/oauth/authorize?{query}"
```

No other parameters belong in that query.